**How to run `/commercial-legal:amendment-history`**

The amendment-history skill belongs to the `commercial-legal` (Commercial Counsel) plugin in Anthropic's claude-for-legal repository. It works from a base agreement and its amendments. These steps cover a run from start to finish.

1. Supply the documents. Several files can go in a single invocation, the base agreement first in this example:

```
/commercial-legal:amendment-history acme-msa.pdf amendment-1.pdf amendment-2.pdf
```

Pasted text also works:

```
/commercial-legal:amendment-history
[paste agreement and amendment text]
```

If nothing is provided, the skill instructs Claude to ask for the documents. Input by CLM ID and input by document repository link are both marked "coming soon".

2. To follow a single clause, add `--provision <clause name>`:

```
/commercial-legal:amendment-history --provision indemnity
```

3. Expect few questions about sequence. For uploaded files, Claude is told to work out the order from document titles such as "Amendment No. 1", "Second Amendment" or "Addendum A", or from dates in filenames and headers, and to proceed without asking. A request to confirm the order is reserved for three cases: filenames that give no indication of sequence (for example `agreement-final.pdf`, `agreement-v2.pdf`, `agreement-markup.pdf`), dates missing from both filenames and document headers, or two documents that appear to be the same amendment version.

4. Choose a next step. Once the output is delivered, the skill has Claude offer three follow-ups. One is tracing another provision. Another is a full playbook review of the current agreement as amended, which routes to the vendor-agreement-review skill. The third is a stakeholder summary of the key changes, which routes to the stakeholder-summary skill.